`messageBatches.list` and `messageBatches.get` are the read-only IAM permissions for message batches on Claude Models on Google Cloud (Anthropic managed). The former authorizes `GET /v1/messages/batches`. The latter authorizes `GET /v1/messages/batches/{message_batch_id}` for metadata and also `GET /v1/messages/batches/{message_batch_id}/results` for downloading results. Both belong to `roles/claude.admin`, `roles/claude.user` and `roles/claude.viewer`, which means a viewer can read batch results.